Code that branches on how a workflow run finished needs two default cases in Claude Managed Agents (beta). A workflow run executes a program the agent wrote, and its outcome arrives in `result` on `workflow_run.status_ended`. The first default covers an outcome you have no branch for: record that the run is over and that it ended in some other way. That rule applies to `result.type`. The second default covers a failure kind other than `timeout_error`, `program_error`, `thread_limit_error` or `unknown_error`: count it as an error. That rule applies to `error.type`.